**Q: If I pair a Sonnet 4.6 main model with an Opus advisor in Claude Code, Sonnet has to do whatever Opus says, right?**

Not unconditionally. The advisor is a deprecated Claude Code tool through which your main model consults a second model and receives guidance. A Sonnet 4.6 main model, like the other supported main models, generally follows that guidance, but it adapts when its own evidence contradicts a specific claim. Two cases show this. A step that the advisor recommended may fail when Claude tries it, or the contents of a file may contradict the advice. In either case Claude surfaces the conflict instead of pressing ahead with the guidance. When the advisor's guidance is readable, press `Ctrl+O` to see what it recommended.